# Recipe: a Python handler that answers programmatic tool calls

**Goal.** Turn each `tool_use` block that Claude's code produces into a timely `tool_result`. This applies to programmatic tool calling on the Claude API, where code in a code execution container calls your tools. It needs `code_execution_20260120` or a later code execution tool version and a supported model, such as `claude-opus-5-6`.

**Input.** Each block has an `id` starting with `toolu_`, a `name`, an `input`, and a `caller`. The caller's `type` is the code execution version, and its `tool_id` is the `srvtoolu_` ID of the code run.

**Handler.** The function below treats the block as a dict. `TOOLS` is your own map from tool names to async functions that return strings, and the 60-second limit is an application choice.

```python
import asyncio

async def answer(block):
    print("run", block["caller"]["tool_id"], "called", block["name"])
    try:
        text = await asyncio.wait_for(TOOLS[block["name"]](block["input"]), timeout=60)
    except asyncio.TimeoutError:
        text = "Error: tool exceeded 60 seconds"
    return {"type": "tool_result", "tool_use_id": block["id"], "content": text}
```

**Why it is written this way.**

- `tool_use_id` repeats the block's `id`, and `content` is what the paused code receives.
- A failure travels in the same kind of block as a success, with the error text as `content`. Claude's code gets that error and can handle it.
- Your own time limit matters because an unanswered call raises `TimeoutError` inside the running code after about 4 minutes. For work that runs long, consider splitting it into smaller chunks.
- The logged `srvtoolu_` value reappears as `tool_use_id` on the final `code_execution_tool_result` block, so logs can group calls by run.

**Sending.** Place the results for every pending call in one `user` message that holds only `tool_result` blocks. Include the `container` ID from the paused response and the original `tools` array.